**Sending Claude apps gateway telemetry to Google Cloud**

Exporting telemetry from the Claude apps gateway directly to Google Cloud's OpenTelemetry Protocol (OTLP) endpoint became possible on September 28, 2026, in Claude Code version 2.1.284. The export relied on the Google Cloud credentials the gateway holds. To use those credentials, a destination under `telemetry.forward_to` took this newly added authentication setting:

```
auth: { google: {} }
```